**Cutting token use by roughly 90% when creating documents**

A developer can have Claude create spreadsheets, slides and PDFs in two ways: by supplying manual instructions, or by using a Skill for the format. The Claude Cookbook's financial notebook of October 15, 2025, whose Python examples use `claude-sonnet-5-5`, compares the two on tokens and puts the saving at around 90% relative to manual instructions. The option with the lower token count is Claude Skills.